**One of my subagents in Claude Managed Agents did something odd, and the session stream barely shows what happened. Is the detail just unavailable?**

It is available, one level down. In Claude Managed Agents (beta), the session-level stream, called the primary thread, is a condensed view: critical events are proxied to it, but a subagent's full activity is not. Each agent in a multiagent session works in its own session thread, and that is where you investigate its reasoning and tool calls.

You have two ways in. You can stream the thread's events from its own endpoint:

```
/v1/sessions/{session_id}/threads/{thread_id}/stream
```

Or you can list the thread's past events for a complete history. Since the odd behavior already happened, listing fits your case, because a thread's stream doesn't replay earlier events.